**Q: My plan is to create the Workspace now and switch its storage region later once the team decides. I assume `"global"` is an option there too?**

Neither part of that plan works. In a Claude API Workspace, the geographic region for data storage is `workspace_geo`, a field of the `data_residency` configuration in the Create Workspace request (`POST /v1/organizations/workspaces`). Its only value is `"us"`, which is also what you get when you omit it, and it is immutable after the Workspace is created.

The value `"global"` belongs to the two inference settings in the same object, `allowed_inference_geos` and `default_inference_geo`. It is not a valid `workspace_geo`.